**Q: I set `expectedResource` on `requireBearerAuth`, so the `audience` option in `jwtVerify` is redundant now. Safe to delete it?**

Leave it in. In the Model Context Protocol (MCP) TypeScript SDK, `expectedResource` never inspects the token. It only looks at what your verifier reports, and refuses the token when the verifier returns a different resource or none. The check of the token's own audience happens in the `jose` library's `jwtVerify`:

```typescript
const { payload } = await jwtVerify(token, jwks, {
  algorithms: ["RS256"],
  issuer: ISSUER,
  audience: MCP_SERVER_URL.href, // keep this
  requiredClaims: ["exp"],
  clockTolerance: 30,
});
```

Here `jwks` is the authorization server's key set, `ISSUER` its issuer identifier, and `MCP_SERVER_URL` your server's URL. Check your package version too: `expectedResource` requires `@modelcontextprotocol/express` 2.0.2, and earlier versions ignore the option.